**I see several script fields on MCP server entries in the Enterprise Admin Console. Which one is for what?**

For Claude Desktop 3P, MCP server secrets come from helper scripts on the device, and three fields take their paths:

- **Headers helper script** supplies a header for a managed MCP server.
- **Client secret helper script** supplies an MCP server's confidential OAuth client secret.
- **Environment helper script** supplies environment variables for a local MCP server.

Enter each script's full path, and install the script on every device in a folder that only administrators can change. The `managedMcpServers` schema describes the output that each of these scripts produces, so check it before you write one.